The value `already_registered`, as the `check` of a lone object in `failed_checks`, reports a conflict on Amazon S3 External Storage, the Admin API's customer-owned storage for Enterprise Frontier Safeguards (beta). Either another Anthropic organization has used part of this setup, or a different AWS account is using the bucket name. A deleted organization's External Storage can still count as one of those uses. On the attach request, if your IAM roles have fixed names, it can additionally mean that another organization has used your AWS account.